**If I want the agent to deploy, I assume the approach is to hand it our deploy shell script and the credentials the script needs?**

No. Anthropic's AI-native SDLC playbook (August 2026) recommends exposing deployment to the agent through MCP instead, with MCP servers for the deployment targets listed as part of the infrastructure for its CI/CD play. Deploy, status, and rollback each become a tool, and the tools are scoped per environment. The result, in the playbook's words, is that "the agent's deployment powers are an allowlist rather than a shell script with credentials." With deployment tooling exposed this way, the workflow that wrote and tested a change can also ship it and roll it back, inside gates that the organization defines for each environment.